**The sector command in Anthropic's equity-research plugin**

Anthropic's GitHub repository anthropics/financial-services collects reference agents, skills and data connectors for investment banking, equity research, private equity and wealth management. Part of it is organized as vertical plugins, which bundle skills, slash commands and data connectors by financial-services vertical. The equity-research plugin is one of these, and among its slash commands is the sector command, defined in `plugins/vertical-plugins/equity-research/commands/sector.md`:

```markdown
---
description: Create a sector overview report
argument-hint: "[sector or industry]"
---

Load the `sector-overview` skill and create an industry landscape report covering market sizing, competitive dynamics, and investment implications.

If a sector is provided, use it. Otherwise ask the user which industry to cover.
```

The block between the two `---` lines holds two fields. The `description` states the purpose of the command, "Create a sector overview report", and the `argument-hint` names the kind of input it takes, "[sector or industry]".

Below that block are the instructions for Claude. The first directs it to load a skill named `sector-overview` and produce an industry landscape report. Three subjects are specified for that report: market sizing, competitive dynamics and investment implications. The second instruction settles which industry the report is about. A sector supplied by the user is the one to use, and when none has been supplied, Claude is told to ask the user which industry to cover.

The repository's README sets a limit that bears on a report with investment implications in its scope. It states that nothing in the repository constitutes investment, legal, tax or accounting advice, that the agents draft analyst work product for review by a qualified professional, and that they do not make investment recommendations.